**Q: I finished reading everything in AI Fluency for Builders, so I assumed I'd already have something showing I completed it. What do I actually have to do to get that?**

You need to pass the final quiz. For the Claude Academy course AI Fluency for Builders, a completion badge, the marker that you finished the course, is added to your account once you pass that quiz. Passing means scoring 80% or higher on its 8 questions. If you have gone through the material but haven't yet taken and passed the quiz, that is the remaining step before the badge is added to your account.